Freelance developer Kenji wants one plugin's mods to run ahead of the others in Claude Code. He put the ordering in a client project's `.claude/settings.json`, then tried a file passed with `--settings`, and neither attempt changed anything.

The keys involved are `prependPlugins`, for mods that run before every user-installed mod, and `appendPlugins`, for mods that run after. Claude Code ignores both keys in project settings, local settings and a `--settings` file. It reads them from managed settings. It reads them from user settings, `~/.claude/settings.json`, only when two conditions hold:

- The machine has no managed settings or `managed-mcp.json` file.
- The session's credential isn't a Team or Enterprise `/login`.

On his own unmanaged laptop, without a Team or Enterprise login, Kenji can set the keys in user settings. On a machine with managed settings, they belong in those.